**Questions and answers on the Accessfy Accessibility Checker plugin**

These answers about Accessfy Accessibility Checker – WCAG 2.2 follow the plugin's listing in the Claude marketplace.

**What does the plugin include?**
It contains a component called Accessfy, two components named `accessfy-audit` and `accessfy-auditor`, a set of slash commands and PostToolUse.

**Where does the Accessfy component run?**
It runs on your computer.

**When does PostToolUse run?**
It runs after a tool call.

**How many slash commands are there?**
There are five, namely `/audit`, `/doc`, `/fix`, `/report` and `/sr`.

**Which command deals with screen readers?**
That is `/sr`. Using Accessfy, it shows a screen reader's movement through a page. Four things are named in its description: the announcements, the Tab order, any keyboard traps and any unnamed fields.

**Can results be saved to a file?**
Yes. The `/report` command saves an Accessfy accessibility report, and the subject of that report can be a page or an HTML file.

**Which formats can a report take?**
The choices for `/report` are HTML, PDF, Excel, SARIF, Markdown and JSON. A user who wants a spreadsheet would pick Excel, for example, and one who wants Markdown text can have the report saved that way.